**Re-applying does not restart it**

The price-tracking agent of a used-camera marketplace has gone quiet. A colleague had deleted its vault by mistake. The developer has since run `terraform apply` several times, and nothing has started again.

This is how an `anthropic_beta_deployment` behaves in the Anthropic Terraform provider. Some runs fail in ways that a retry cannot fix, such as when the deployment's environment or vault was archived or deleted. The API responds by pausing the deployment, and Terraform never resumes it.

Two attributes explain the state. The read-only `status` shows `paused`, and `paused_reason` gives the reason:

```hcl
output "tracker_status" {
  value = anthropic_beta_deployment.tracker.status
}
output "tracker_paused_reason" {
  value = anthropic_beta_deployment.tracker.paused_reason
}
```

Since `status` is read-only, editing it is not an option. The developer has to fix the cause, here the missing vault, and then unpause the deployment as a separate step.